**I'm writing my first classifier prompt for Claude Approvals. Does the model only see the diff, or can I refer to other things too?**

It sees more than the diff. A run of a custom (`repo/`) classifier can read these parts of the pull request: title, description, labels, author, commit messages, changed files, diff, approvals, and required reviewers. It can also read the classifier's own earlier runs, your policy files (such as `.claude/approvals.yml`, where the approval rules live), and the files under `.claude/classifiers/`.

Review threads are the part you opt into. List `findings` under `tools` in the classifier's `def.yml`, and the run reads parts of those threads as well. Claude Approvals is in public beta for organizations on Team and Enterprise plans.